Longer-tenured Claude users tend to supply more examples, choose an interaction style with more intent and state the tone they expect more clearly. People who keep using Claude seem to find these habits on their own, and the growth does not follow a straight line. A trainer short on time can therefore show a team the different ways of shaping Claude's output and let them practice. Anthropic's AI Fluency Index groups these behaviors under the name Description skills.